`IAuthServiceEvent` is the interface that an authentication listener implements in the Zoom Meeting SDK for Windows. The Zoom plugin's Windows Meeting SDK skill says all of its pure virtual methods, 6 in total, must be implemented. Besides `onAuthenticationReturn`, which handles the result, the example supplies empty bodies for the other five and wraps the last in a `WIN32` check:

```cpp
void onLoginReturnWithReason(LOGINSTATUS ret, IAccountInfo* info, LoginFailReason reason) override {}
void onLogout() override {}
void onZoomIdentityExpired() override {}
void onZoomAuthIdentityExpired() override {}
#if defined(WIN32)
void onNotificationServiceStatus(SDKNotificationServiceStatus status, SDKNotificationServiceError error) override {}
#endif
```